account-changes is part of the Whatagraph Marketing plugin for Claude. It reports what changed in the ad accounts: the campaigns, ad sets, ad groups and ads that started, stopped or moved spend sharply. According to the plugin's Claude marketplace listing, the changes are shown by client and ranked by how much spend is at stake.